# Design note: subagent output and tool calling in Claude Code, November 2026

This note covers three items from Claude Code's November 2026 releases that affect how delegated work and tool calls are carried out. A subagent is an agent that works under the main session and returns an answer to it.

## Answers that run too long

A subagent's reply can be cut off at the output token limit. Before version 2.1.325, such a subagent returned only the end of its answer. From 2.1.325 (November 13, 2026), Claude Code began asking the subagent for the whole answer again, more briefly. The intended result is a complete, shorter answer in place of a closing fragment.

## Progress summaries

Subagent progress summaries are written by requests of their own. One environment variable removes both the summaries and those requests when it is set to `1`:

```bash
CLAUDE_CODE_DISABLE_AGENT_PROGRESS_SUMMARIES=1 claude
```

The variable was listed in the release notes for 2.1.323 (November 12, 2026), but it had been available since 2.1.318. An installation on 2.1.318 therefore already supports it.

## Code Mode

Version 2.1.323 added Code Mode, in which Claude writes JavaScript to call its tools. It shipped as an experimental feature that must be opted into, and an organization can have it turned off.

## Summary of choices

| Item | How it starts applying | Version |
|---|---|---|
| Retry of a cut-off subagent answer | Changed behavior in the release | 2.1.325 |
| Turning off progress summaries | Set the variable to `1` | 2.1.318 |
| Code Mode | Experimental opt-in | 2.1.323 |